An administrator who wants the Claude Office add-in to carry their organization's cloud settings needs a customized manifest XML file. Those settings are attached to the taskpane URL of the canonical manifest, which a script named `scripts/build-manifest.mjs` fetches first. The command that produces this file is `/claude-for-msft-365-install:manifest`, from the claude-for-msft-365-install plugin in the GitHub repository anthropics/financial-services. The script takes a host, an output file and key=value settings:

```bash
node "${CLAUDE_PLUGIN_ROOT}/scripts/build-manifest.mjs" outlook manifest-outlook.xml \
  <provider keys> entra_sso=1 graph_client_id=<your-app-guid>
```